**The gap between knowing a tool and starting with it: "Claude Cowork in an Hour: Where do I start?"**

Anthropic's webinar "Claude Cowork in an Hour: Where do I start?" begins from a particular diagnosis of why people stall with Claude Cowork. In the company's account, a person has heard what Claude Cowork can do and may even have opened it, and then nothing follows. Anthropic does not blame difficulty of use. The obstacle it names is that "it can do anything" is surprisingly hard to act on for someone with forty things due and no idea which one to hand over first.

The session answers that problem by demonstration. It lasts one hour, is available on demand, and runs a few tasks in Claude Cowork from start to finish. Viewers need no prerequisites and no setup.

Two of its topics deal directly with the first handoff, meaning the first piece of work a person passes to Claude Cowork instead of doing it themselves. One is a handful of tasks worth handing off today, presented together with the pattern that makes a task a good fit, so that viewers can spot later candidates without help. The other is the request itself, which the webinar calls the ask. Some prompts produce something usable, while others hand the work right back to the person who wrote them, and the session shows the difference. It also covers the small details that turn "here's a rough start" into "here's the thing, done."

Anthropic says that by the end of the hour a viewer will know how to run a first real task and exactly where to go next.